Linking a cloud account connects an AWS account, Google Cloud project, or Azure subscription to an Anthropic organization in three stages. First, identify the account by entering its ID in the Verification Portal, where organizations request Anthropic's programs. Second, grant verification access, which gives Anthropic read access that differs by cloud and can be removed later. Third, verify: the portal checks the result of the setup that an admin ran in the cloud. A finished account shows as Linked.